**`DISABLE_AUTOUPDATER` in Claude Desktop SSH remote sessions**

`DISABLE_AUTOUPDATER` set to `1` turns off the background updates of the Claude Code engine. In SSH remote sessions with Claude Desktop on third-party (3P) installed from the offline installer, Claude Desktop itself starts the engine on the host with that value. The engine is one of the two programs that the app puts on a host, alongside the remote server, and the Claude Desktop version determines the version of both.